**Cowork in Claude Desktop and the BAA**

Cowork in Claude Desktop is covered as an Eligible Service in Claude Enterprise under versions of Anthropic's Business Associate Agreement (BAA) accepted after 12/2/25, on one condition. The HIPAA configuration must be applied to Claude Code (local mode) and Cowork (local mode), where local mode means sessions on a member's own computer. Without the configuration, Cowork in Claude Desktop is available to use but not covered.